Voice attributes can be read from the brand personality descriptions in design files, and writing guidelines are often stored next to visual specs. The places to check are file descriptions, comments, and any "voice and tone" sections of the design system documentation. This is the guidance on Figma design systems given by the discover-brand skill in Brand Voice, a plugin from Tribe AI for Claude Cowork.